`is_error` separates the three result kinds in a partly failed batch action, which is a computer use response (`computer_toolset_20260801`, Claude API) containing several calls:

- Each action that succeeded gets its normal result.
- The action that failed gets `is_error: true` and a text description of what went wrong.
- Each later action gets `is_error: true` and the fixed halt text, exactly `Not executed: an earlier computer action in this turn failed.`

A model such as `claude-opus-5-6` reads what succeeded, failed and was skipped, then replans on its next turn.